An IT architect has hooked a chat analytics agent up to the company's data warehouse and has time for one more integration this quarter. The candidates include the internal search tool, the incident log and several others.

Anthropic's data team, writing in August 2026 about its Claude Tag deployment in Slack, gave a direct ranking. After the warehouse itself, it said, the highest-leverage information to add is a connection to a knowledge graph, internal search, or even just well-organized incident and changelog feeds. The reasoning is that the explanation for a metric's movement frequently sits in discussions, incident trackers and release notes instead of the data model. Claude Tag can also be connected so that it reads and draws context from key channels across Slack.